`read:members` and `write:members` are scopes on a Claude Enterprise (claude.ai) Admin API key. The `read:members` scope is needed for `GET` requests to the member and invite endpoints, and the custom-role endpoints accept it as well. The `write:members` scope is needed for `POST` and `DELETE` requests to the member and invite endpoints, such as sending an invite or removing a member.